**`-video_size`, `-pixel_format yuv420p` and `-f rawvideo` for Zoom raw video**

These three flags describe raw YUV video from the Zoom Meeting SDK for Linux to ffplay and ffmpeg, as used in the Zoom plugin's Linux guide. `-video_size WxH` sets the frame dimensions, and the guide advises checking the output filename for them. `-pixel_format yuv420p` names the I420/YUV420 planar format. `-f rawvideo` declares raw video input with no container. The first command below plays the file and the second converts it to MP4.

```bash
ffplay -video_size 640x360 -pixel_format yuv420p -f rawvideo video.yuv
ffmpeg -video_size 640x360 -pixel_format yuv420p -f rawvideo -i video.yuv -c:v libx264 output.mp4
```